A freelance developer is writing a Model Context Protocol (MCP) server that posts invoices to a third-party accounting service. The service requires each user to authorize access through OAuth, and she wonders how to send someone through that sign-in while a tool call is in progress.

URL mode of MCP elicitation suits this flow. Elicitation lets a server request input from the user, and in URL mode the server provides a URL for the user to open. The interaction happens out of band, and its data never passes through the client. That makes URL mode suitable for sensitive flows such as credential entry or third-party OAuth authorization.

In protocol version 2026-07-28, her server may use URL mode only when the client declared it in the request's `elicitation` capability, as here:

```json
"elicitation": { "form": {}, "url": {} }
```

An empty object (`{}`) declares form mode only, which rules URL mode out.